**A first conversation with an agent, all in the browser**

A product manager at a travel-booking company wants to chat with a prototype itinerary agent before anyone writes integration code. The company runs self-hosted Claude Managed Agents, whose console (the webpage at the server's API address) covers the whole flow:

1. Select **Agents** in the sidebar and click **Create agent**.
2. Pick a starting point, such as **Blank agent**, enter a name, and click **Create agent**. The agent's page opens.
3. Click **Start session**, select an environment, and click **Create session**. The session's page opens.
4. Type a message in the box at the bottom of the page and send it.

The page updates as the agent works. In step 3 he should choose an environment that a worker is polling, since a blank agent's built-in tools, such as `bash`, run on a worker.